A workflow run that goes idle partway through its work in Claude Managed Agents (beta) hasn't necessarily failed or ended. One cause is that the session's spend, which includes the run's, hit its cap. A run paused for that reason resumes when the cap is raised or removed. The `workflow_run.status_idle` event doesn't state why a run paused, so the client should compare spend with the session budget, whose amount, `max_list_cost.amount`, is in cents (`"500"` is $5).